**Advisor pairings and total cost in Claude Code**

The advisor tool, which is deprecated in Claude Code, lets a main model consult a second one, and Claude calls it at decision points rather than on every turn. For that reason, a faster main model paired with a stronger advisor typically costs less than running the stronger model for the whole session. The saving is typical, not guaranteed. Advisor usage is included in the session totals that this command shows:

```
/usage
```